**Can someone explain this line from our Claude Managed Agents stream loop? There's no `contains` check, so how does it skip anything?**

```java
if (!seenEventIds.add(obj.orElseThrow().get("id").asStringOrThrow())) continue;
```

That one line does two jobs. `seenEventIds` is a `HashSet<String>`, and `add` returns true for a new id and false for one already in the set. A new event gets recorded and processed, while a repeated one hits `continue`. Here is the line in the Java SDK's live-tail loop (SDK 3.3.0 or later for direct iteration):

```java
for (var event : stream) {
    Optional<Map<String, JsonValue>> obj = event._json().orElseThrow().asObject();
    if (!seenEventIds.add(obj.orElseThrow().get("id").asStringOrThrow())) continue;
    // handle the event
}
```

`stream` comes from `client.beta().sessions().events().streamStreaming(session.id())`. After a reconnect, fill the set with ids from the listed history before this loop starts.